**Rebasing on an unreleased-feature branch**

`git rebase --onto` is the rebase form that the rules shared by the Claude SDKs and the CLI prescribe for work on unreleased API features. Such a feature has its own branch, and hand-written work for the feature targets it. Those branches get force-pushed, so contributors rebase this way, as the anthropic-sdk-rust CLAUDE.md states:

```sh
git rebase --onto <new-base> <old-base-sha>
```